During month-end close, a period-end accrual schedule can be prepared with every accrual's entry computed, its support cited and its journal entry (JE) drafted. Each drafted JE still awaits a controller's approval and does not count as a posting. In the Fund Admin plugin on the Claude plugin marketplace, the skill that produces this schedule is accrual-schedule.